**Checking whether a new scheduled job was saved to disk (TypeScript Agent SDK)**

A scheduled job created by an agent on the Claude TypeScript Agent SDK is either written to `.claude/scheduled_tasks.json` or is session-only. The creation result can signal which through an optional boolean called `durable`: true means persisted to that file, and false means session-only. Next to it sit the job `id`, the readable `humanSchedule` and the `recurring` flag. This object is `CronCreateOutput`, the result of the `CronCreate` tool.

```typescript
function describe(job: { id: string; humanSchedule: string; recurring: boolean; durable?: boolean }) {
  if (job.durable === true) console.log(`${job.id} persisted: ${job.humanSchedule}`);
  if (job.durable === false) console.log(`${job.id} is session-only`);
}
```